**Q: We need an embeddings vendor to go with our Claude app, since Anthropic has no embedding model. What criteria should we compare them on?**

Three factors are worth weighing, according to your needs and preferences.

The first is dataset size and domain specificity. Look at how large the model's training dataset is and how relevant it is to the text you plan to embed. More data, or data closer to your domain, generally produces better in-domain embeddings.

Inference performance comes second. That covers embedding lookup speed and end-to-end latency, and it matters particularly for large-scale production deployments.

The third is customization. Check whether the vendor lets you continue training on private data or specialize a model for a very specific domain. Doing so can improve performance when your text uses a unique vocabulary.